**Not asking for the export path twice**

To avoid repeating setup questions, Claude for Manufacturing keeps the export folder path, the inventory of files, and how often they refresh in the `## Plant context` block. A consolidation run looks there first. A plant with no profile yet is asked for the path a single time, that path serves the whole run, and the user is offered the setup skill so later runs can skip the question. The skill that owns these settings is `onboarding`, and the one that reads them is data-consolidate.